Imagine a spam-detection eval for a Claude API application in which 90 of 100 messages are labeled "not spam." Answering "not spam" every time yields 90% accuracy, so a model's score is hard to interpret without that figure beside it. For classification-style evals, the label distribution should be checked and the score of always guessing the most frequent label should be published with the model's results. Claude Platform's eval health checklist calls that figure the majority-class baseline and files the check under class balance.